At the energy company where Henrik works, new cloud services are defined in code rather than built by hand. He is starting from scratch on Google Cloud and needs the service that signs in Claude Code users and forwards their model requests.

The `terraform/` reference for Claude apps gateway fits his case. It sits under `examples/gateway/gcp` in the `anthropics/claude-code` GitHub repository and describes the Cloud Run deployment as infrastructure-as-code, intended for a greenfield deploy. Henrik runs it in three stages:

1. A targeted apply creates the Artifact Registry repo, which holds the gateway image.
2. He builds the gateway image and pushes it to that repo.
3. A full apply completes the deployment.

The Terraform is a working example and not a supported production artifact, so Henrik reviews it and adapts it to his environment. It automates the Cloud Run track rather than the GKE track.